**Our database treats a Linked billing connection ID as permanent for each customer. Will that hold if we later ask customers for an additional scope?**

It won't. A connection in Linked billing (beta on Claude Platform) joins a customer's Claude organization to one of your user profiles, and a change of scopes replaces it. Suppose a customer linked with `billing:attribution` and now approves with `offline_access` added. The code exchange ends the earlier connection along with its OAuth tokens, then creates a new connection that has a new ID. Make the column updatable, and save both the new connection ID and the new OAuth tokens from that exchange. Handle 5xx responses with care too: after one, the earlier connection might have ended already.